**Failure handling in the Duende `AddOAuth2Introspection` handler**

The `AddOAuth2Introspection` handler from `Duende.AspNetCore.Authentication.OAuth2Introspection` replies `401` both to an inactive token and to a failed introspection call. A C# Model Context Protocol (MCP) server should separate the two: in `OnAuthenticationFailed`, inspect `context.Error` and throw unless the token is inactive, so the client receives a `500`. The handler also lacks `OnChallenge` and `OnForbidden` events, and its `401` carries no `WWW-Authenticate` header. Write the `401` and `403` challenges somewhere else, for example in an `IAuthorizationMiddlewareResultHandler`.